**Q: I maintain our error-handling runbook. What exact text does Claude Mythos Preview return when someone tries to disable thinking, and what should the entry advise?**

The Claude API responds with a 400 `invalid_request_error` carrying this message:

```text
"thinking.type.disabled" is not supported for this model. Thinking defaults to adaptive mode when not specified; use "thinking.type.enabled" with "budget_tokens" for extended thinking.
```

The cause is that Claude Mythos Preview always thinks, so `"disabled"` is never a valid type for it. Have the entry tell people to leave out `thinking` and lower effort. Match on the second sentence if you need to tell this error apart, because other models that always think return a message with the same opening sentence followed by different advice.